At a coworking space operator, a developer loads a Slack channel's Claude settings in the morning, edits them over lunch and saves them in the afternoon. A colleague changed the same channel at noon, and the developer is surprised that the save raised no conflict.

The Claude Tag API (beta, Claude Enterprise organizations only) behaved as designed. A change that finishes between your read and your write does not cause a `409`, so that status cannot serve as a warning about stale data. A `409` with no error code means something narrower: something else changed or removed the resource while the request itself was running. The fix is to read the resource again and resend the change if it is still needed. When the `409` response holds `error.details.error_code`, the developer looks that code up in the API's list of error codes instead.